**Unredacted by necessity: the preserved-thinking capture**

A preserved-thinking capture is a recording of Claude API request bodies, used to measure where models such as Claude Mythos 5.1 lose earlier reasoning after history edits. It holds the conversation as the end users had it. Redaction is not an option, because the check compares the bytes of the conversation, and altering them breaks the measurement. Protection has to come from handling: keep the files uncommitted and delete them when done.